Two oddities bother the developer of a real-estate brochure generator. Her uploader carries a lookup table that maps extensions to MIME types, and the column for expiry dates in her dashboard is always blank because the field never arrives.

Both trace back to the `files-api-2025-04-14` beta header on her Claude Files API requests. With that header, `Content-Type` on the uploaded file part is required, and file objects do not return `expires_at`, the timestamp at which a file expires.

The Files API is out of beta, so she can drop the header. Without it, `Content-Type` on the file part is optional and the type is detected when omitted. `expires_at` is then always present, and `null` means that the file has no expiration. One case still calls for an explicit type: plain-text files such as .csv or .md are uploaded as `text/plain` for use in a `document` block.